**Matching prerequisite codes across a check**

When a student's response reveals a prerequisite gap, meaning prior-grade content that is not yet secure, the teacher guide from Anthropic's `k12-check-for-understanding` skill routes it to a named prior standard code. Those same codes have to appear in the math check's meta block, its six descriptive rows. There Claude lists between one and three of the most relevant backward-progression standards, pairing every code with a short gist. The row holding them is `Prerequisite standards`, defined in `references/math.md` of the `k12-teacher-skills` GitHub repository.